One image does not have to mean one request to Claude. An application can attach an identical image to several requests, each with its own specialized prompt that covers a single aspect of the job and nothing else. Repeating the input while varying the prompt is one way to split up a task in a parallelization workflow, the pattern in which sub-tasks run at the same time before a last step brings their results together.